**Q: What's the deal with Genspark's billboard about a shorter work week?**

Genspark put its bet on a billboard along US-101 in San Francisco: a three-day work week. The premise, as Anthropic's customer story describes it, is that AI can handle busywork such as aligning slide bullets, building pivot tables and formatting documents, so that people can spend their time on what they actually value. CTO Kay Zhu tied it to Anthropic's agentic coding tool: "We want to bring the Claude Code experience that software engineers have to all white-collar workers." He called the distribution of the latest capability "super uneven," since some people's lives change totally while a lot of people haven't experienced it yet. "We want to accelerate that transition," he said.